A shop owner using an inventory assistant attaches last year's price list by mistake and clicks "remove". The developer behind the assistant has to make that button take the file away from the agent without ending the work in progress.

In Claude Managed Agents (beta), a file on a running session is a resource, and `DELETE /v1/sessions/{session_id}/resources/{resource_id}` removes it. The ID to supply is the resource ID, returned when the file was added or when resources are listed. It looks like `sesrsc_01ABC...`. In Python:

```python
resource = client.beta.sessions.resources.add(
    session.id,
    type="file",
    file_id=file.id,
)

client.beta.sessions.resources.delete(resource.id, session_id=session.id)
```

The resource ID comes first as a positional argument, and the session ID is passed by keyword. From a terminal, the matching CLI command is `ant beta:sessions:resources delete`.